"Is the answer from startup the last word?" Hannah, a platform engineer at a game studio, wanted to know this after a colleague's long coding session in a Linux distribution on Windows began with Claude Code reporting that it wasn't using the company's values. She had planned to restart the app repeatedly just to trigger another look.

That depends on the version. In a Code session in WSL (Windows Subsystem for Linux), Claude Desktop 18.19841.0 or later asks Claude Code at each start whether it applies the organization's Claude Desktop policy values. If Claude Code answers no, Claude Desktop 19.56994.0 or later asks again after each turn. The repeat question follows only a "no" answer. To get these follow-up checks during a session, Hannah should update her colleague's machine to Claude Desktop 19.56994.0 or later.